The Tone-by-Context Matrix, a table in the guideline template of Tribe AI's Brand Voice plugin for Claude Cowork, assigns tone settings to each kind of communication. For a demo or presentation it sets medium-high formality, high energy and high technical depth, with the key principle "Show, don't just describe". For an enterprise proposal it sets high formality, medium energy and high technical depth, with the key principle "ROI and precision".